Amara manages build configuration for a sales training app that ships on two mobile platforms. Her colleagues have upgraded the embedded meeting library, compared its files across versions and passed their basic tests. She asks whether anything in the project setup still needs attention.

One step remains in the Zoom plugin's upgrade checklist for the Zoom Meeting SDK React Native wrapper. The Zoom plugin is a partner-built Claude plugin, and the fifth and last step of this checklist is re-validating the Android and iOS setup requirements from the docs. It names three areas: permissions, min/target SDK, and pod/gradle notes.

The plugin's stated reason for its version drift guidance is that the wrapper and the native SDKs evolve. Amara opens the docs and checks her project's permissions, its min/target SDK values and its pod/gradle setup against them.